**Opening a panel or detaching while dictating in Claude Code**

Opening the transcript viewer during a tap-to-record dictation in Claude Code ends the recording, and so does a panel such as the model picker appearing. Both cases produce the footer text `dictation stopped: the prompt lost focus`. A recording in a background session also ends once the last terminal still attached to that session detaches, and the footer text for that cause is `dictation stopped: the terminal detached`.